**Notifying the user and building pressable rows in a mod**

Authors of Claude Code mods gained two interface tools in version 2.1.295 (October 8, 2026). A list row that should act as one pressable while holding a chip or dim detail can be built by passing strings and `Text` as children of `Button`. An alert that should arrive as a native notification, honor the notification setting the user chose, and report the channel that delivered it is raised with `$.ui.notify`.